**Q: The memory tool comes from Anthropic, so I assume the API sandboxes the file access and I don't need my own checks?**

That assumption is wrong. The Claude API memory tool (`memory_20250818`) is client-side: Claude requests file operations, and your application runs every one of them against storage you control. The security safeguards are therefore your responsibility.

Path validation is required for every path in every command. A malicious path such as `/memories/../../secrets.env` can reach files outside the memory directory, so your handler must reject anything outside `/memories`. In Python, `pathlib.Path.resolve()` and `relative_to()` help confirm that a resolved path stays inside it. You should also track file sizes, cap how large a file can grow, and periodically delete memory files that haven't been accessed in a long time.